**I assumed Security Guidance was only a pattern matcher that flags bad function names. Is that all there is to it?**

No, pattern matching is one of three parts. According to its listing in the Claude plugin marketplace, the Security Guidance plugin combines pattern-based warnings on edits, an LLM-powered diff review on Stop, and an agentic commit reviewer. The listing says the commit reviewer catches injection, XSS (cross-site scripting), SSRF (server-side request forgery), hardcoded secrets, and 25+ other vulnerability classes. The parts act at different moments: the pattern warnings come as Claude edits files, the diff review runs on Stop, and the third part reviews commits.